A tax rate of 21-28% is the range treated as typical when Claude checks the inputs to a discounted cash flow (DCF) valuation. Four other checks accompany it: comparing revenue growth with industry benchmarks, testing historical margins against the company's business model, confirming the diluted share count with attention to recent buybacks or new issuances, and establishing whether the balance sheet shows net debt or net cash. That last check is marked as critical for valuation. The checklist belongs to step 1 of the dcf-model skill in the model-builder plugin of Anthropic's financial-services GitHub repository.